Brand materials found across a company's tools do not all deserve equal trust, so they can be graded on a scale from 0.1 to 1.0. Outdated content (STALE) gets 0.1, background information (CONTEXTUAL) gets 0.3, real communications (CONVERSATIONAL) get 0.6, the brand applied in practice (OPERATIONAL) gets 0.8, and official documentation (AUTHORITATIVE) sets the 1.0 baseline. These five categories and their trust weights come from the source-ranking reference of the discover-brand skill, part of Tribe AI's Brand Voice plugin in the anthropics/knowledge-work-plugins repository on GitHub.